**IT tells me the company already has an "organization" in the Claude Console. Does that help me get at Claude Code analytics?**

Yes. A company with a Claude Console organization can use the Admin API with that organization, and the Claude Code Analytics endpoints are part of the Admin API. The endpoint `/v1/organizations/usage_report/claude_code` returns daily aggregated Claude Code metrics, and its records cover only usage authenticated against that Console organization.

To call it, authenticate with a Console Admin API key, an access token with the `org:admin` scope, or an organization-scoped personal or service account key. A key limited to a single workspace doesn't work. The Console organization is what matters here: the Admin API isn't available to organizations on the claude.ai Team plan.